A person who keeps highlights in Readwise and documents in Reader can give Claude access to that whole library through a plugin in the Claude marketplace. The listing describes the access as covering "your full library of Readwise highlights and Reader documents". That plugin is named Readwise, its tagline is "Save, read, search, and learn", and its page is claude.com/marketplace/plugins/readwise.